**Q: Hi all, we have a few internal tools built on the Python Agent SDK. Is there a way for each one to put its own name and version on the requests it makes?**

Yes. Set `client_app` in `ClaudeAgentOptions` to your app's identifier, and it appears in the User-Agent header. The option takes a string, defaults to `None`, and requires Python Agent SDK 0.2.181 or later.

```python
from claude_agent_sdk import ClaudeAgentOptions

options = ClaudeAgentOptions(client_app="my-app/1.0.0")
```

The environment variable `CLAUDE_AGENT_SDK_CLIENT_APP`, set through the `env` option, also identifies your app in the User-Agent header.